**Does revoking a mystery CA close the incident? Our Owner removed one from the Claude Enterprise MCP tunnel that none of us could explain, and I was about to mark the ticket done.**

Keep the ticket open. If nobody can account for a certificate authority (CA) under the tunnel's **Certificates**, you also need to follow the procedure for responding to a compromised tunnel. That holds even when the Owner has already revoked the CA.

There is one narrow exception. A single entry for a CA that one of your installs lost counts as accounted for, unless its key could be exposed. If the key could be exposed, respond to the tunnel as compromised. On a research preview tunnel, these instructions apply only on release 3.0.0 or later.